**Q: I keep hitting upload errors with `claude --cloud` about git versions and checkout layout. The repo is on GitHub already. Can I skip the upload entirely?**

Yes. Those requirements belong to the bundle upload, where Claude Code packages your local repository and sends it to the cloud session. For a repository on GitHub, you can have the session clone it instead:

1. Push your branch.
2. Install the Claude GitHub App on the repository.
3. Start the session again with `claude --cloud`, so that it clones from GitHub.

Installing the app matters even if you connected GitHub with `/web-setup`, because with feature-flag fetching on, Claude Code uploads a github.com repository that lacks the Claude GitHub App.